A request for the members of an RBAC Group has to say which group it means, and it does so in the URL path. For the group with the ID `rbac_group_012rppKaSVsmTo6NqRDXQXNF`, the request line reads:

```
GET /v1/organizations/rbac_groups/rbac_group_012rppKaSVsmTo6NqRDXQXNF/members
```

That ID string fills `rbac_group_id`, the only path parameter that the Claude API's List RBAC Group Members endpoint takes. Access to this endpoint is limited to Claude Enterprise organizations.